**Passing `container` on a follow-up request**

`container` on a Claude API request selects an existing code execution container, using the ID from an earlier response's `container` field. Programmatic tool calling shares these containers with the code execution tool. Without the ID, each request gets a new container, and with it, state is kept. Reuse stops being a choice while a programmatic tool call awaits your result: the API then rejects a request that lacks the ID. In the Python SDK, with `history` and `tools` standing for your own lists:

```python
response = client.messages.create(
    model="claude-opus-5-6",
    max_tokens=4096,
    container="container_xyz789",
    messages=history,
    tools=tools,
)
```